**"Only adds instructions for Claude" and organization plugins**

**Only adds instructions for Claude** is a label on a plugin's page, and it drives the one exception to silent installs of organization plugins in Claude Desktop on third-party (3P). Normally an organization's plugins install and turn on with no confirmation. In version 20.10192.0 or later, if a plugin from the organization's marketplace carries this label but the files that Claude Desktop downloads can do more, such as run code, Claude Desktop asks before installing it.